Between 15 and 25 key components with real file paths, linked by 20 to 40 relationships drawn from actual imports or calls, is the recommended starting content for an interactive map of a particular codebase. The components are sorted into logical layers (UI, API, Business Logic, Data, External), and presets such as "Full System", "Frontend Only", "Backend Only" and "Data Flow" switch between views. This pre-population guidance comes from the code map template that ships with the playground skill in Anthropic's Playground plugin.